**Q: We run Claude Tag for two separate Claude Enterprise organizations. Can one script switch between them with a parameter or the `anthropic-workspace-id` header?**

Neither option exists. In the Claude Tag API, a beta for Claude Enterprise organizations, the key decides the organization: each request acts on the organization that the Enterprise Admin API key belongs to, and no request names one. To act on your second organization, the script has to send a key that belongs to that organization.

The `anthropic-workspace-id` header can't steer anything either. The API ignores it, because nothing in Claude Tag belongs to a Claude Platform workspace. Sending the header leaves the request acting on the key's organization as usual.